**Catching a wrong approach early**

Rafael maintains a data pipeline and wants to delegate a repair that colleagues debated in a Slack thread. They floated three approaches, and he worries Claude will choose a rejected one and be well into the work before he notices.

His handoff to Claude Tag, the `@Claude` assistant in Slack, can include a checkpoint. He pastes the thread's link under this message:

```text
@Claude read the thread linked below and take over the fix it describes. Post your plan here before changing anything.
```

The second sentence does the protective work. Asking for the plan first gives Rafael a chance to redirect Claude before it starts. The plan appears in the thread where he pasted the link, since Claude works there and not in the linked thread. If the plan follows a rejected approach, he replies in that thread with the correction.